**Is there a way to set up our plugin marketplace once for a whole repo, so I don't have to chase every teammate to add it?**

Yes, use project scope. From your shell, inside that repository, run this command one time:

```bash
claude plugin marketplace add your-org/your-marketplace --scope project
```

It writes a `.claude/settings.json` file. Commit that file so it reaches everyone who works in the repository. Claude Code then registers the marketplace for each teammate who trusts the folder, so trusting the folder is the condition on their side.

Note that this is the `claude plugin marketplace add` shell command, as opposed to the `/plugin marketplace add` command that users type inside a Claude Code session.